**`path` on agent and skill entries (TypeScript Agent SDK)**

In the `getContextUsage()` response of the TypeScript Agent SDK, `path` appears on `agents` entries and on `skills.skillFrontmatter` entries, starting with Agent SDK v0.3.304. It holds the absolute path of the file that defines the agent or skill, as located on the machine where Claude Code runs. The field is optional: it is absent when no file defines the entry. An agent passed in through the `agents` option and a skill built into Claude Code are two such cases.